`k12-lesson-plan-creation/rubrics/`, in the `evals` directory of anthropics/k12-teacher-skills, contains the rubrics for scoring lesson-plan outputs. `shared.csv` holds the core criteria for all lessons, and four files are subject-specific: `math.csv`, `ela.csv`, `science.csv` and `social_studies.csv`. An evaluator applies `shared.csv` first and then layers in the relevant subject file, whose criteria extend the shared set. A 7th grade ELA lesson, for example, is scored against `shared.csv` plus `ela.csv`.